Weeks after an agent cleaned up the tide-table code of a surf-forecast app, the app's developer wonders whether the record of that work still exists. He had assumed that the conversation disappeared on its own once the branch was pushed.

It does not disappear. He used GitHub access in Claude Managed Agents (beta), which mounts a repository in a session sandbox. A session is a stateful resource, and its transcript persists until the developer deletes it. If he wants the old transcripts gone, deleting them is his step to take.

Zero data retention (ZDR) does not cover this feature: GitHub access in Managed Agents is not eligible for ZDR. One exception exists, which is self-hosted Managed Agents under Legacy ZDR. Outside that case, he should plan on each transcript staying stored until he removes it.